Two identifiers are needed before Claude can show an advisor a page that CAISey cited, and a document from the Claude for Financial Advisors plugin contains both. The session ID sits at the end of the link for the thread that produced the citation, written as `https://members.caisgroup.com/caisey/<session ID>`. The citation ID comes right after the words "CAIS citation" in the bracketed reference, whose full pattern is `[CAIS citation <citation_id>: <document>, page <pages>]`. These two items are the CAISey session link and the CAIS citation.